"Revenue beat by $120M or 3%" is sample wording, not a real result, that shows how to put a number on the gap between a company's reported figures and the estimates. An earnings update written under these instructions opens with the verdict of beat or miss, sizes the variances in that way, and gives the reasons the quarter departed from expectations. The instructions are addressed to Claude by the earnings-analysis skill in Anthropic's anthropics/financial-services repository on GitHub.